**Shortening the ordinary task through the prompt**

A team whose median Claude task is too slow gains little from stops set above healthy task lengths, because those rarely move p50 or p90. A prompt-level approach reaches further: let the model know that time is important and let it see how much has passed. These two changes, the time-matters instruction and the elapsed-time display, aim at everyday tasks and not just outliers. Published measurements of them don't transfer to a placement other than the tested one.